Three things involving a Claude Managed Agents environment produce no webhook: an update that changes no field, archiving an environment a second time, and the environment's work items. Real lifecycle changes are reported in this beta feature. Creation sends `environment.created`, a change to one or more fields sends `environment.updated`, and archival sends `environment.archived`. Deletion sends `environment.deleted`, even if the environment had been archived earlier.